**A PHP text block call that threw after the SDK upgrade**

This line worked before the move to Claude API version `2026-10-21` and now fails with "Unknown named parameter":

```php
ManagedAgentsTextBlock::with(text: 'Hello Claude!', type: Type::TEXT);
```

The unknown parameter is `type:`. A beta Managed Agents text block can have only one type, so the upgraded PHP SDK took that argument out of `with()`. Removing `type: Type::TEXT` fixes the call. Review calls written without argument names as well, because whatever came after `type` in them moves up by one position.